**Q: What comes back when I call the connector usage endpoint, and which headers does it take?**

The Claude API's Get Connector Usage endpoint, `GET /v1/organizations/analytics/connectors`, accepts an optional `anthropic-version` header. Its response contains a `data` array of `AnalyticsConnectorActivity` rows. Each row describes one connector and carries four kinds of figures: per-product metrics (`chat_metrics`, `claude_code_metrics`, `cowork_metrics`, `office_metrics`), a user count (`distinct_user_count`), authentication counts (`managed_auth_distinct_user_count`, `individual_auth_distinct_user_count`), and tool-call counts (`read_call_count`, `write_call_count`, `unclassified_call_count`).

```
GET /v1/organizations/analytics/connectors?date=2026-07-15
```

The endpoint is available to organizations on a Claude Enterprise plan and requires an API key with the `read:analytics` scope.